**Q: CVP approved, and we use Microsoft Foundry. Where's the switch? Also, can we add more cloud accounts?**

The switch is in Anthropic's Verification Portal. Log in, open the Cyber Verification Program (CVP) page, and turn on your tier under "Access on linked accounts." Approval alone doesn't activate it.

Claude Platform on AWS and Claude Platform on Google Cloud work the same way as Microsoft Foundry. On a third-party platform, you go to the same place and turn on your tier for that platform.

To add more accounts, link them through the Verification Portal, which handles AWS, Google Cloud, and Azure accounts. Amazon Bedrock and Google Cloud Agent Platform have extra requirements of their own.